**`browserFallback` in `inferenceGatewayOidc` (Claude Desktop on 3P)**

`browserFallback` is a boolean that lets the broker sign-in flow of Claude Desktop on third-party (3P), which uses the OS Microsoft Entra broker, continue in the system browser if the broker is missing or reports a fault. Register the redirect URIs of both flows, and leave `resource` unset. After a fallback, the app stores any refresh token that the identity provider returns. A Conditional Access policy that checks the device can refuse the browser sign-in. The parent object is deprecated but keeps working.